The clinical-trial-protocol-skill, part of Anthropic's life-sciences repository, instructs Claude: "Do NOT pre-read subskill files". Subskills are the separate instruction files for each workflow step, and the skill has each one loaded on demand, only when its step executes. The reason it gives is that pre-reading all subskills wastes context and memory. The skill also notes that its workflow automatically handles resuming from existing waypoints, the saved files that hold its analysis data.